Drafting next quarter's budget, a finance analyst at a game studio needs to know how spending on Niteshift will show up. The studio has a spending commitment with Anthropic and also holds some credits, and he wants to know what those can cover.

Niteshift, a cloud agent platform powered by Claude, supports linked billing (beta), under which Anthropic bills for Claude usage in Niteshift when it bills the customer's Claude Platform organization directly and that organization is linked. The customer can pay for that usage in two ways: with an existing Anthropic commitment or pay as you go. The studio's commitment can therefore apply. Two limits matter for his budget. Some credits can't be used, so he should not assume the studio's credits will count. And any subscription that Niteshift charges is billed separately, so it needs its own line apart from Anthropic's bill.